Action approval and monitoring has its own skill within Ads Reporting & Optimization, a set of 18 read-only skills that Automations.app made for the Claude marketplace. It applies when approving and monitoring actions is the primary task, and it comes with one stated limit: it is draft only. The skill's name is `ads-change-approval`.